The `handbook-updates` skill in Anthropic's employment-legal plugin loads its context from the plugin's configuration file:

```
~/.claude/plugins/config/claude-for-legal/employment-legal/CLAUDE.md
```

It takes three things from that file: the location of the employee handbook, the list of state supplements, and the update cadence. The workflow later goes through each state supplement listed in this file when it assesses the impact of a proposed change.